Graduate student Camille lets Claude Code run build and test scripts on the same MacBook that holds her thesis drafts. She has been reading every shell command closely, worried that one might touch files or contact hosts unrelated to the project.

The Claude Code `sandbox` setting addresses this by isolating the Bash commands Claude runs from her filesystem and network. It is unset by default, so `sandbox.enabled` is `false` until she turns it on:

```json
{
  "sandbox": {
    "enabled": true
  }
}
```

After that, three sub-objects narrow or widen what sandboxed commands can touch: `filesystem`, `network`, and `credentials`. The `sandbox` object can go in any settings file: user, project, local, or managed. The sandbox runs on macOS, Linux, and WSL2. If it can't start, Claude Code runs commands unsandboxed unless `failIfUnavailable` is also set.